**The `--environment` flag in Claude Code**

`--environment <environment-id>` is a Claude Code CLI flag that targets a self-hosted environment when you dispatch a session. Pass the environment's `ccpool_` ID, and it overrides both the `/remote-env` pick and the fallback environment choice for that invocation.

```text
--environment <environment-id>
```

The flag requires Claude Code v2.1.224 or later. Claude Code rejects Anthropic-hosted `env_` IDs passed to it, so use `/remote-env` to target Anthropic-hosted environments.